An agency looks after two Claude API products, a meeting-notes tidier and a difficult puzzle-solving agent, and assumes that one migration plan will suit both. The model × effort walk, a search over model tier and effort pairings (cells) for the cheapest one that clears a quality floor, suggests running each separately. It starts at the entry cell, the highest cost-plausible new-generation tier at low effort, and two measured migrations diverged right there. On the ordinary-workload eval the entry cell passed at low effort, so the walk stepped down a tier. On the frontier-hard eval it failed the floor, so the walk stepped right, and the same tier's medium-effort cell passed by one point, close enough to need a second run. The agency should probe the entry cell on each product's own eval.